**How Claude Code follows a long-running MCP task**

Once a Model Context Protocol (MCP) server hands Claude Code a task, Claude Code follows it by polling. The first check comes immediately after the task answer, and another comes each poll interval, with `{ "taskId": ... }` identifying the work. Each reply must be marked `"resultType": "complete"`, unlike the initial answer's `"task"`, and the tasks extension also requires `taskId`, `status`, `createdAt`, `lastUpdatedAt`, and `ttlMs`. A `null` `ttlMs` is allowed, and a reply may add `statusMessage` or `pollIntervalMs`. The method that the server implements for these checks is `tasks/get`.